# Research requests without links, and how the fetch step appears in a stream

Users of an application built on the Claude Messages API often leave out the URL. One names a document: "read the README from the anthropics/anthropic-sdk-python repository." Another names only a subject: "find recent articles about quantum computing and analyze the most relevant one in detail." Enabling web search together with web fetch serves both. Web search locates pages, and web fetch retrieves the full content of a page or PDF.

For the named document, `claude-opus-5-6` finds the page through web search and then fetches the result. For the subject, it works through four stages within the request: a search for relevant articles, a selection of the most promising results, a fetch of their full content, and a detailed analysis with citations. That workflow uses `"citations": {"enabled": true}` on the fetch tool.

When the response is streamed, the fetch stage has a recognizable shape:

| Order | Event | What it carries |
| --- | --- | --- |
| 1 | `content_block_start` | A `server_tool_use` block named `web_fetch` |
| 2 | `content_block_delta` | An `input_json_delta` with the URL in `partial_json` |
| 3 | (none) | A pause while the fetch runs |
| 4 | `content_block_start` | The `web_fetch_tool_result` block |
| 5 | Further events | The rest of the response |

A `server_tool_use` block represents a call to a tool that Anthropic runs. An application can therefore learn which search result was chosen by reading the URL in row 2, before the page content arrives in row 4.